`mcp-client-2026-11-21` is the MCP beta header that turns on image passing in the MCP connector on Anthropic's Messages API. With it, Claude gets the actual image when a tool on a remote Model Context Protocol (MCP) server returns one. The Claude changelog entry of December 18, 2026 attaches a condition: a developer sends this value as the only MCP beta header.

```
mcp-client-2026-11-21
```